Reading mail that has arrived, and fetching the files attached to it, are tasks an AI agent can carry out on the Resend email platform. For messages, the two available actions are listing and reading. For the attachments of received messages, the two actions are listing and downloading. This inbound support comes from the Resend connector, the MCP server that Resend lists in the Claude marketplace.